Parents use a music school's chat widget to find open lesson slots and book one. The hosted calendar behind it offers many more actions, and the developer's current guard is a system prompt sentence asking Claude to ignore them.

An allowlist in the MCP connector states the same rule in configuration. The connector is a beta feature of the Messages API that attaches remote Model Context Protocol (MCP) servers, and its `mcp_toolset` entry in `tools` determines what is enabled. The pattern has two steps: set `enabled: false` in `default_config`, which turns the whole set off, then explicitly turn on each wanted tool by name in `configs`. Per-tool settings override the default, so only the two named tools remain active.

```json
{
  "type": "mcp_toolset",
  "mcp_server_name": "google-calendar-mcp",
  "default_config": { "enabled": false },
  "configs": {
    "search_events": { "enabled": true },
    "create_event": { "enabled": true }
  }
}
```